**Telling a session what to do**

After a Claude Managed Agents (beta) session has been created, the task reaches the agent as an event. For a proposal-writing coordinator agent, that task might state the prospect's name, industry, seat estimate, usage tier and output path in plain text. The text goes in a text block, the block goes in the event's `content` list, and the event is typed `user.message` and delivered through `client.beta.sessions.events.send` in the Python SDK.

```python
task = (
    "Build a proposal for Meridian Health, a regional healthcare system with "
    "~8500 employees. Estimate 600 seats at heavy usage. "
    "Write to /mnt/session/outputs/proposal.md."
)
event = {"type": "user.message", "content": [{"type": "text", "text": task}]}
client.beta.sessions.events.send(
    session.id, betas=["managed-agents-2026-04-01"], events=[event]
)
```